The head of an IT help desk wants an agent to look up tickets and search the team's troubleshooting articles. Both systems are reachable only from the office network, and she does not want to put them on the open web to make the project work.

MCP tunnels are the Claude Managed Agents feature for this case. Anthropic announced them on May 19, 2026 in research preview, with access by request. They connect agents to Model Context Protocol (MCP) servers inside a private network without exposing those servers to the public internet. Through the tunnel, internal databases, private APIs, knowledge bases and ticketing systems become tools the agents can call. Her ticketing system and knowledge base are both on that list. The first step is to request access to the research preview.